For most of the year, nothing happens on the server that a marathon organizer set up for its bib-assignment agent. A process sits there around the clock asking for work that arrives in a few busy weeks, and the developer would prefer to have it do something only when a run begins.

Claude Managed Agents offers webhook-driven wake for self-hosted sandboxes, the environment type in which the agent loop stays with Anthropic and tool execution happens on your infrastructure. The usual worker is always on: `EnvironmentWorker.run()` loops until cancelled. The alternative is to register a webhook for the event `session.status_run_started`. When that delivery arrives, the service verifies it, acknowledges it, and drains the work queue in the background, handing each claimed item to `handle_item()` (the Python SDK name; `handleItem()` in TypeScript, `HandleItem()` in Go). With `drain=True`, the poller stops once the queue is empty.